**First check for a rejected Cobrowse token**

Claim names, the field names in the JWT payload, are the first thing to validate when Zoom Cobrowse reports a token as invalid. One example of a wrong name is `user_identity` written where `user_id` belongs. The Zoom plugin in Anthropic's knowledge-work-plugins repository recommends this order of checking in its Cobrowse SDK authorization reference, for the error that reads `Invalid token` and carries code `124`.